**The `/livestream` path of a Zoom meeting**

`/meetings/{meetingId}/livestream` is the Zoom Meetings API path for a meeting's livestream. A `GET` returns livestream details and a `PATCH` updates the livestream. The sub-path `/status` accepts its own `PATCH`, which updates the livestream status. The Zoom plugin's Meetings inventory in anthropics/knowledge-work-plugins files these under the Live streaming tag with the following operation IDs.

```
GET   /meetings/{meetingId}/livestream          getMeetingLiveStreamDetails
PATCH /meetings/{meetingId}/livestream          meetingLiveStreamUpdate
PATCH /meetings/{meetingId}/livestream/status   meetingLiveStreamStatusUpdate
```